A customer-owned bucket for Enterprise Frontier Safeguards (EFS, in beta) sits in the customer's cloud account, but the customer may change its contents in only one way. The team can write its response files there, and only if the bucket receives Safety Cases, which people at the customer's organization review. Nothing else should be written to the bucket, and the rest of what it holds must be left as it is.